`Anthropic\RequestOptions` is the class that carries request options such as `maxRetries`, `timeout` and `streamIdleTimeout` in the Anthropic PHP SDK. Its static `with(...)` constructor builds the options, and the result goes into the named argument `requestOptions:`. Given to `new Client(...)`, the options become the default for all Claude API requests from that client. Given to a method call, they configure only that request.

```php
use Anthropic\Messages\Model;
use Anthropic\RequestOptions;

// Default for all requests
$client = new Client(requestOptions: RequestOptions::with(timeout: 20));

// This request only
$result = $client->messages->create(
    maxTokens: 1024,
    messages: [['role' => 'user', 'content' => 'Hello, Claude']],
    model: Model::CLAUDE_OPUS_5_6,
    requestOptions: RequestOptions::with(timeout: 60),
);
```